**Why a skill near the end of a long list never appears**

An organization that provisions more than 200 skills to the Claude Office add-ins through a third-party platform (Amazon Bedrock, Google Cloud Vertex AI, Microsoft Foundry or an LLM gateway) will find that only the earliest 200 names reach Claude. The cut follows the order of the list, and admins cannot configure it. Built-in skills and uploaded skills sit outside the count. Moving essential skills to the top protects them. The list in question is the `skills` array that the organization's bootstrap endpoint returns to Claude for M365.